**Q: I'm poking around Managed Agents on Amazon Bedrock and want to check what tool permissions a thread's agent has. Does the thread list show that anywhere?**

Yes, look in `agent.tools` on each thread. In the documented example response of List Session Threads, a beta Managed Agents endpoint on Bedrock, the array has one entry of type `agent_toolset_20260401`:

```json
"tools": [
  {
    "configs": [],
    "default_config": {
      "enabled": true,
      "permission_policy": {
        "type": "always_ask"
      }
    },
    "type": "agent_toolset_20260401"
  }
]
```

The entry has a `configs` array, empty in this sample, and a `default_config` object. Inside `default_config`, `enabled` is `true` and `permission_policy` is an object whose `type` is `always_ask`. Those values describe the sample agent, so read the same fields in your own response to see your agent's settings.